Suppose a compliance team at a Claude Enterprise organization wants a copy of session transcripts from work that has already finished. The team pulls them: it sends requests to Anthropic's API and gets the records back for audit or export. The timing is after the fact, and the calls run from the organization to Anthropic. The feature that works this way is the Compliance API.